Removing finished feature flags from code without changing production behavior is a task that Claude handles, according to a plugin's marketplace listing, by treating LaunchDarkly as the source of truth. Claude can audit the project to find stale or fully launched flags and take the finished ones out of the code. The audit and the removal both belong to CodeControl, a skill group in the LaunchDarkly plugin.